**Checking headers against the body on an MCP server**

Header values and request body values have to agree in the Model Context Protocol (MCP) Streamable HTTP transport, protocol version 2026-07-28. Every server that processes the message body MUST confirm this agreement, and a value that arrived Base64-encoded is decoded before it is compared. If any validation fails, the server MUST refuse the request at two levels. The HTTP status is `400 Bad Request`, and the JSON-RPC error code is `-32020`, whose name is `HeaderMismatch`.